**Enumerating a whole directory with one key**

A job that reads organizations and settings and then continues to users and group members crosses a permission boundary in the Claude Compliance API. The first half needs one scope and the second half needs another:

| Data | Scope |
| --- | --- |
| Organization directory, settings | `read:compliance_org_data` |
| Users, user preferences (beta), group members | `read:compliance_user_data` |

With only the first scope, the job stops at List organization users with 403 Forbidden. Selecting both when the Compliance Access Key is created avoids that failure.